`approve_request`, `reject_request` and `open_ticket:123` are sample identifiers for buttons in Zoom Chatbot API message cards. A webhook handler routes each click by reading the button's `value`, and the advice is to make those values stable action IDs like these three. The recommendation appears as the "Routing Tip" in the button-actions example of the team-chat skill, which belongs to the partner-built Zoom plugin for Claude in the anthropics/knowledge-work-plugins GitHub repository.